# Reading a Claude API request on version 2026-10-21, line by line

This cURL command sends one message to the Messages API under API version `2026-10-21`:

```bash
curl https://api.anthropic.com/v1/messages \
  -H "x-api-key: $ANTHROPIC_API_KEY" \
  -H "anthropic-version: 2026-10-21" \
  -H "content-type: application/json" \
  -d '{
    "model": "claude-opus-5-6",
    "max_tokens": 1024,
    "messages": [{"role": "user", "content": "Hello, Claude"}]
  }'
```

**The URL.** Messages go to `https://api.anthropic.com/v1/messages`.

**`x-api-key`.** The key comes from the `ANTHROPIC_API_KEY` environment variable.

**`anthropic-version`.** For code that calls the API over plain HTTP, this header is the switch. An integration on `2023-06-01` moves to the newer version by sending `2026-10-21` here. Applications built on an Anthropic SDK switch differently. Their requests carry whichever API version was current when the SDK's major version came out, so they upgrade the SDK.

**`content-type` and the body.** The payload is JSON that names the model `claude-opus-5-6`, sets `max_tokens` to 1024 and holds a single `user` message.

Editing the header is only the first of three upgrade steps. The second is to fix the code for every breaking change in `2026-10-21` that touches the integration and, for SDK or CLI users, to make the edits that the new SDK or CLI version needs. The third is to test against `2026-10-21` before releasing. The version switch and the fixes go out in one release. Anthropic names one command as the easiest way to upgrade code from `2023-06-01` to `2026-10-21`:

```text
/claude-api api-version
```

One platform has an exception. On Amazon Bedrock, `2026-10-21` is available only for Claude 4.7 and later models, so Bedrock calls to models numbered 4.6 or lower keep their current version.